**Q: Why does the Zoom CoBrowse quickstart break when I move it into a plain HTML page served by Express?**

Zoom CoBrowse SDK quickstarts assume Vite or a modern build pipeline, so a plain HTML/Express adaptation can break. The troubleshooting guide in the cobrowse-sdk skill of the Zoom plugin for Claude gives two fixes. First, load the SDK exactly as the official snippet expects, because script order matters. Second, avoid bundler-only patterns in plain HTML unless you add a bundler, a build tool that packages JavaScript modules for the browser. The guide's examples of such patterns are ESM (ECMAScript module) imports and `import.meta`.